**`$.ui.render` and `CommandRow`**

`$.ui.render` lets a mod (plugin code that extends Claude Code) draw a component that other mods can wrap, restyle or replace. `CommandRow` lets mods draw a command's label in the slash menu. Both drawing features were added in Claude Code 2.1.333, released on November 30, 2026.